**Q: My support agent wrote a reply to ticket T-1050 in the agent-sdk-workshop customer-support breakout, but I can't tell if it's any good. Is there something to compare it against?**

Yes. The customer-support breakout in Anthropic's agent-sdk-workshop repository comes with a gold output reference for T-1050, the ticket where a past-due customer asks for a refund of a "duplicate" $149 charge. The reference contrasts two typical outputs. A lazy system prompt produces a refund of a legitimate charge with no account lookup. The careful starting `SYSTEM_PROMPT` in `config.py` produces an explanation of both charges, no refund, and an internal note. Participants use the contrast to calibrate their own results. The reference also maps each prompt instruction to its effect and provides a validation checklist.